**I'd understood that zero data retention is flat-out impossible with the Fable models because of the 30-day rule. Is there really no exception?**

There is one, with limits. Claude Fable 5.2, Claude Fable 5.1, and Claude Fable 5 are Covered Models, meaning Anthropic applies additional safeguards to them, and by default their prompts and completions are retained for at least 30 days. Eligible customers, however, get the option to use zero data retention (ZDR) with these three models for their own internal business applications.

Don't plan on it as permanent. The option is available for a limited time and is intended as a transition to Enterprise Frontier Safeguards (EFS), which combines automated safety monitoring with the option of keeping retained monitoring data in customer-controlled cloud infrastructure. Anthropic may modify or withdraw the ZDR arrangement, including in response to misuse.